**A later `compaction` block releases retained history**

A later `compaction` block, generated by the `compact_20260112` threshold edit on the Claude Messages API, can free messages that async tools obliged you to keep. It must meet two conditions: it has a summary, and no call was running at it. You can then drop every message before that later block. Note the side effect. Any `tool_addition` or `tool_removal` block among the dropped messages, which changed the tools mid-conversation, is undone as well.